**Decision guide: fixing generic frontend output from Claude**

This guide applies the reasoning in Anthropic's article "Improving frontend design through Skills," published November 12, 2025.

**Is the complaint about one specific default?** A direct instruction may be enough. Anthropic says Claude is highly steerable with the right prompting and that results improve immediately with lines like "avoid Inter and Roboto" or "use atmospheric backgrounds instead of solid colors."

**Does the problem span several dimensions?** Expect to write more. Specialized tasks need more context, and frontend guidance reaches across typography principles, color theory, animation patterns and background treatment.

**How detailed should the guidance be?** Anthropic advises prompting at the right altitude, meaning the right level of specificity, as it did in its context engineering article. Guidance that dictates exact hex codes is hardcoded logic and sits too low. Guidance that is vague and assumes shared context sits too high. Targeted language that gets the model thinking critically about each design axis is sufficient, without detailed technical instructions.

**Should it go in the system prompt?** Anthropic argues against that. Python debugging, data analysis and email writing would all carry design context they do not need, and an excess of tokens in the context window can degrade performance.

**Where does it belong?** In a skill. Anthropic describes skills as prompts and contextual resources that activate on demand. They supply specialized guidance for a specific type of task without permanent context overhead, so a prompt that works can be reused and still appears only in the context that calls for it.